The Canopy build plan, in Anthropic's archived repository anthropics/riv2025-long-horizon-coding-agent-demo, gives the Kanban board and the issue detail panel their own keyboard shortcuts. On the board, arrow keys navigate cards, Enter opens issue detail, Space selects a card, M assigns to me, T changes type and P changes priority. For issue detail, the shortcuts reference lists Escape to close the panel, E to edit the summary, A to change assignee, L to change labels, C to add a comment and Cmd+Enter to save and close.